# Symptoms and causes: Resumable Messages in the Claude SDK

Each entry concerns requests that pass `resumption` to the Claude SDK's beta Messages methods. Resumable Messages is in beta (header `resumption-2026-10-08`) and lets a paused turn continue with a token. Automatic resuming means that the SDK continues such turns itself.

**The tool runner ended before Claude finished.** If automatic resuming isn't in use, this is expected: the tool runner stops when the request hits `max_tokens` or the server timeout.

**A paused turn on the thread helper needs to continue.** Either create a new tool runner on that thread or send a request with no messages. The helper supplies the token, so your code doesn't attach it.

**Requests fail as soon as resumption is enabled.** Check for the SDK's fallback middleware, which returns an error for any request that enables Resumable Messages and doesn't work with automatic resuming either. Server-side fallback is the replacement where it is available; with automatic resuming, it covers just the first request of a turn.

**`content` came back empty under automatic resuming.** The turn reached your limit or had no token, so the SDK handed it over as it stood. An incomplete block is in `incomplete_content`.

**The call returned an error partway through an automatically resumed turn.** A failed resuming request yields its error and no token. Start the turn again.

**`usage` looks too low.** For an automatically resumed turn, `usage` is the turn's total. When more than one model served the turn, however, it reflects the last model alone. Read `usage.iterations` for all of them.